Running Claude conversations normally continue with the `system` and `tools` of their last successful request, which keeps earlier thinking valid. That practice stops when either field holds something that has to be deleted: a secret, injected text or personal data. The text comes out of in-progress conversations too, and every thinking block in them is deleted along with it. Setting `prefix_mismatch_behavior` to `"drop_block"` does not do the job, since it leaves those blocks in the stored history. Losing preserved thinking is the accepted cost of this removal.